Noor, a research assistant, has a handful of procedures she barely cares about, such as one named `old-citations`, and others she wants Claude to match reliably. She considered deleting the minor ones to make room but would like to keep them around.

They are Claude Code skills, and their names and descriptions share a character budget in the skill listing that Claude Code loads into context. When the listing overflows, some descriptions are dropped. To free budget for other skills, she can set low-priority entries to `"name-only"` in the `skillOverrides` setting:

```json
"old-citations": "name-only"
```

An entry set this way is listed without a description, which leaves more of the budget for the skills she cares about. Noor applies it to her lowest-priority skills and leaves the important ones untouched.